**How can I tell ahead of time what Claude Desktop will do if my bootstrap endpoint returns a bad value for some key?**

Find that key in the published JSON Schema for Claude Desktop bootstrap responses (the configuration your own server returns per user) and read its `x-whenUnreadable` annotation. There are three cases:

- `{"applies": <value>}`: the app applies the value named in the annotation.
- `{"unusable": true}`: the app treats the key as set but unusable. An invalid `managedMcpServers` list is an example, and it keeps the tools of plugins' servers blocked.
- No annotation: the app treats the key as unset.

These rules cover invalid values such as a wrong type. A `null` or an empty string counts as unset and isn't considered invalid.